**Q: For a listening standard, I'd expect `k12-lesson-plan-creation` to have kids respond by speaking or pointing instead of writing. Do I have that right?**

Yes. The skill's output contract, in Anthropic's repository anthropics/k12-teacher-skills, requires student tasks to match the skill the standard names, and the match works in both directions. Listening and speaking skills get spoken, pointed, sorted, drawn or circled responses. Decoding, spelling and writing skills happen on paper, where students read and write real words on a student page. A further limit applies as well: the lesson's scope statement binds every task that follows it.